An esports coaching tool pulls replay data through repeated tool calls and uses prompt caching on the Claude API, which lets repeated prompt content be served from a cache. The developer has turned on thinking and wonders whether Claude's reasoning needs separate handling or sits outside the cache.

In a tool loop, a thinking block is cached together with the tool results that come after it:

```text
Assistant: [thinking] [tool_use: get_replay]
User:      [tool_result: round-by-round data]
```

Here the `thinking` block goes into the cache with the `tool_result` that follows. The developer sends the assistant message back unchanged, blocks in their original order.

One action undoes the benefit. Changing the `thinking` setting between a tool call and its result makes cached messages miss, and the API serves that request with thinking off without returning an error. The price of a cache read differs by model.